**Our designer has a fully branded meeting screen ready. My instinct is to get Zoom working on Android with the stock interface before wiring up the custom one. Is that the sensible order?**

That order matches the advice in the Meeting SDK Android 5-Minute Preflight Runbook, a file in the partner-built Zoom plugin for Claude in anthropics/knowledge-work-plugins. The runbook says to choose the default/full UI first. The move to a custom UI should come only after joining or starting a meeting works stably. For your project, that means holding the branded screen back until join and start are reliable with the default interface.